**Three steps to clear reply records from your database**

Removing the records that a self-hosted Claude Managed Agents server keeps of each model reply takes three steps. First, bring every server to the latest release, since an earlier release won't start with the setting involved. Second, change the setting. Third, restart your servers. New records stop, and the existing ones are permanently gone from the database, usually within 2 hours of the last restart, although copies in backups remain. The cost is that a reply can no longer be traced to its session. The setting is `store.model_request_retention_days`, and the value is `0`.